Home brewers chat back and forth with an assistant in a fermentation-logging app. Its Ruby backend traces calls to Claude, and the developer keeps a side table mapping timestamps to chat threads so she can tell which thread a call came from.

The Anthropic Ruby SDK lets her label the call itself with an OpenTelemetry conversation ID. For one Messages API call, the ID goes into `request_options`, a keyword argument passed to `client.messages.create` next to `model`, `max_tokens` and `messages`:

```ruby
message = client.messages.create(
  model: "claude-opus-5-6",
  max_tokens: 1024,
  messages: [{role: "user", content: "My stout stalled on day four."}],
  request_options: {open_telemetry: {conversation_id: "conv_42"}}
)
```

The nesting runs from `request_options:` to `open_telemetry:` to `conversation_id:`, and the value here is the string `"conv_42"`. Since the setting belongs to that single call, she passes her thread's ID on each call that should carry it.